The operations lead at a consulting firm asked staff to tag their Claude work and wants to see who follows through. His quarterly pull shows only null in that column.

He is reading `claude_apps_tagged_request_count` from the Claude API's beta List User Activity endpoint, `GET /v1/organizations/analytics/users` (Claude Enterprise plan, `read:analytics` API key scope). The field counts a user's requests to Claude models that ran under a tag, across all products. A request in a project counts if the project has a tag. Any other request counts if its chat or session has one. A recent day's count can still grow.

The value is null if tags aren't available to the organization, the date range is over 31 days, rows are grouped, the request filters by `rbac_group_id` or `project_id`, or the counts can't be read. A quarter exceeds 31 days, so he should request ungrouped ranges of 31 days or fewer.